**"The path to an AI-native SDLC" on changes that span teams**

"The path to an AI-native SDLC," an Anthropic article from December 17, 2026, explains how to handle one change that spans several services and teams. The spec gets a single owner. Each team then writes a sub-spec, a document that links to the spec and states that team's responsibility. Before the build starts, the sub-specs are compared for gaps and overlaps.